@LucaButBoring and @madhaviai champion a proof of concept for a two-level agent definition in the Model Context Protocol (MCP) community. Beside it stands the Agents Extension evaluation and recommendation, for which the champion is given as TBD. No target date is listed for either item, and each is marked In Progress. Together they make up the discussion topics in the charter of the MCP Agents Interest Group.